Whether MCP tool schemas load on demand by default behind an LLM gateway depends on the installed version of Claude Desktop on 3P. For most gateway deployments the dividing line is version 18.57950.1. From that release onward, MCP tool search runs without any configuration, and an administrator who wants it off sets `toolSearchEnabled` to `false`. Apps older than 18.57950.1 behave the opposite way: they need `toolSearchEnabled` set to `true` before tool search runs.